**Q: How does Claude pick among lots of Agent Skills? My `SKILL.md` body explains the use cases in depth, so can the description stay thin?**

It shouldn't. Claude chooses by the `description` field in the frontmatter, possibly from 100+ available Skills, and each Skill has exactly one such field. Only the name and description are pre-loaded at startup, and Claude reads `SKILL.md` once the Skill becomes relevant.

The two parts therefore have separate jobs. The description needs enough detail for Claude to determine when this Skill is the one to select. The rest of `SKILL.md` supplies the implementation details. Move the essence of your use cases up into that single description.